A property manager pastes the same three paragraphs of instructions into Claude every time she needs a tenant notice drafted, and she wonders whether there is a way to teach it the routine once. Anthropic's answer is a Skill. Its guide "How to create Skills: Key steps, limitations, and examples," dated November 19, 2025, defines Skills as "custom instructions that extend Claude's capabilities for specific tasks or domains."

The instructions are written in a file named SKILL.md. Creating that file, the guide says, teaches Claude how to handle specific scenarios more effectively, with the aim of turning a general-purpose assistant into a specialized expert for a particular workflow. For the property manager, the domain is tenant notices, so the paragraphs she has been pasting would become the instructions in her SKILL.md file.